**`/v1/organizations/ip_allowlist` gives me 404. Wrong URL? I'd expect 401 or 403 for auth problems.**

The path is right. These beta Claude Admin API endpoints return 404 when `anthropic-beta: admin-ip-allowlist-2026-10-22` is missing, the access token lacks the `org:admin` scope, or the credential doesn't match your organization type. Individual Claude Console accounts and organizations that can't use the endpoints get it too.

A 401 means the credential is missing, not valid, scoped to a workspace, or created for a parent organization and not in one of its organizations. A plain 403 means the Enterprise Admin API key lacks the scope or the linked account's role can't manage the allowlist. When a cloud platform manages the organization, the endpoints aren't available, and you get 403 or 404.